The head of a university lab's data team has been asked by a research assistant to approve a plugin. The assistant wants to use it with the lab's sample-tracking database, which runs on Cloud SQL for MySQL. Before answering, the team head wants to know whether the marketplace entry shows any mark from Anthropic.

It does. The plugin is Cloud SQL MySQL, and its listing in the Claude marketplace is marked "Anthropic verified". The label sits next to the plugin's description, which says it is there to "Connect and interact with a Cloud SQL for MySQL database and data."

He can check this himself by visiting claude.com/marketplace/plugins/cloud-sql-mysql and looking under the plugin's name, where the words "Anthropic verified" appear ahead of the description.